A ferry operator's timetable chatbot on the Claude API has 1,100 test cases. The developer wants a model to look over each one and is unsure what to tell it.

For sets beyond a few hundred items, a per-case LLM auditor fits: one isolated model call per case, costing roughly N cheap-model calls for N cases. A prompt that works well opens as follows, with field names adapted to the eval's schema:

```
You are auditing a single case from an evaluation suite. Given the prompt, the reference answer, and a description of how the grader decides pass/fail, flag any of the following. Be conservative - only flag when reasonably confident.

PROMPT:
{prompt}

REFERENCE ANSWER:
{gold}

GRADER BEHAVIOUR:
{grader_description}
```

The three slots carry the case's prompt, its reference answer and the grader's pass/fail behaviour. After them come the list of issues to answer yes/no and the JSON format for the verdict.